The `allow` rules in `.claude/settings.local.json`, Claude Code's personal per-project settings file, apply without the workspace trust step, the step in which you trust the folder. Claude Code requires that step for the committed `.claude/settings.json`, but it treats the local file as yours and not the repository's. The exemption lasts only while the file is untracked. Once git tracks `.claude/settings.local.json`, the trust step applies to it as well.